**Parent organization keys and project tags**

A parent organization's key can't be used to group or filter by project tag in the Usage and Cost Analytics API. Such a request returns a `400` error. The fix is to switch keys: send the request with each child organization's Analytics API key instead. Reports by project tag are in beta on Claude Platform.